attribution-ads-ga4 is one of the read-only skills in Attribution PPC & Organic - Automations.app, a plugin in the Claude marketplace. Its listing says to use it when Google Ads versus GA4 (Google Analytics 4) is the primary task. The skill compares conversion action, event, counting method, the interaction-date and conversion-date columns, attribution eligibility and modeled inclusion.